**Carrying settings across a model change on a managed agent**

Imagine an agent with a chosen effort level, fast mode and a pinned inference location. Sending only a new model ID resets all three in Claude Managed Agents (beta), since the update swaps out everything stored with the old ID. The safe order is to retrieve the agent, decide what to keep, and resend it. Resending has one limit: a setting the new model can't take produces a 400 error, and the agent remains as it was. These settings are `effort`, `speed` and `inference_geo`, all held inside the `model` field.